The `/thesis` command in the equity-research vertical plugin of Anthropic's anthropics/financial-services repository, which creates or updates an investment thesis, includes a rule for deciding which company Claude works on. Its command file states:

```
If a ticker is provided, use it. Otherwise ask the user which position to review.
```

A company ticker supplied with the command settles the matter. When the command arrives without a ticker, Claude is instructed to ask the user which position to review.